**Q: How can I tell whether a user question calls for search plus code execution on the Claude API? And is it strictly one search followed by one calculation?**

Apply two tests: does the question need up-to-date information, and does it need nontrivial computation over that information? When both answers are yes, pairing web search (`web_search_20260209`) with code execution (`code_execution_20260521`) is a good fit. "Compare this quarter's earnings across the top five cloud providers" passes both tests, since the figures must be current and then processed. The order isn't limited to a single round. Typically the flow is search, then run code, then optionally search again if the first pass surfaced a gap.